**Most of my work is open chromatin data, plus a side project comparing perturbed cells. A colleague mentioned a scvi-tools skill for Claude. Does it do anything beyond gene expression, and which models would I be looking at?**

It does, and both of your projects fall inside it. In the scVI-Tools skill bundle for Claude, chromatin accessibility analysis is covered by two models, PeakVI and scBasset. Perturbation analysis is covered by one, contrastiveVI. The bundle is a single skill, so the same installation serves the chromatin work and the perturbation side project. Researchers working with scATAC-seq are among the users it is particularly useful for, especially when they want guidance on model selection and parameter tuning.